`agent_identity.issuer` plus one signing key setting make up the smallest agent identity configuration for a self-hosted Claude Managed Agents server. The issuer is an `https://` URL with no default, and each agent token carries it as the `iss` claim. For the key, choose exactly one of `key_file`, `key_secret`, or `kms_key`. Any agent identity setting turns the feature on, so both pieces become required once you set even one other value, such as `agent_identity.direct.audiences`.

```yaml
agent_identity:
  issuer: https://identity.example.com
  key_file: /etc/cma/signing-key.pem
```